**Two ways to link an AWS account for Bedrock user profiles**

An AWS account link connects an account that sends user profile IDs to Amazon Bedrock with the organization that creates those profiles. The starting point depends on the account. If you want Enterprise Frontier Safeguards or zero data retention (ZDR) for it, always start the link from AWS, and ask your Anthropic account team how. Link any other account from the Verification Portal. Then tell your account team which accounts you linked.